Midway through a refactor in an isolated checkout, a mobile developer asks Claude to spin up another fresh branch checkout for a quick experiment, and it doesn't happen. The limit comes from Claude Code's `EnterWorktree` tool, which creates or enters git worktrees. Once the session is already inside a worktree, the tool can no longer create a new one. Only the form that takes a `path` remains, and that path has to lie under `.claude/worktrees/` in the session's repository.

The same restriction applies to a subagent whose working directory is pinned, for example one set up with `isolation: worktree`. To move on from where she is, she points Claude at an existing worktree inside `.claude/worktrees/`. A checkout stored somewhere else on her disk isn't a valid target from within a worktree session.